# Glossary: six terms in a Linked billing setup

These terms come up while preparing a product for Linked billing, a beta feature of the Claude API.

**Linked billing.** An arrangement in which the people who use your product cover the Claude usage inside it from their own Claude organization. No customer can link until you have set the product up, one time, as an OAuth app in the Claude Console.

**OAuth app.** Your product's registration with Anthropic. You make one by clicking **Create** at platform.claude.com/customers/oauth-apps. Its job is to bind a redirect URI to a client ID.

**Redirect URI.** The address in your product where the browser lands once a customer has approved. It has to satisfy the redirect URI rules.

**Client ID.** A public identifier with the prefix `clid_`, shown at the top of the app's Console page. It accompanies every request to `auth.claude.com`, Anthropic's authorization server, and the redirect that takes a customer to the approval page is one of those requests.

**Client assertion.** A short-lived JWT that your identity provider issues to your back end. Sending it shows `auth.claude.com` that a request comes from your app. The issuer, such as AWS, Google Cloud, or Kubernetes, is chosen as the **Identity provider** on the app's **Client authentication** tab, and **Register a new issuer** adds one.

**Expected audience.** The value that the **Client authentication** tab reveals after you click **Save**. Each client assertion must hold exactly this value in its `aud` claim.

Setup is finished when the app has its client ID, client authentication, an operator service account (the non-human account that bills linked customers), and a default workspace (where requests made with a customer's own access token run), and you have decided whether to get refresh tokens.